The contracts MCP server in the anthropics/healthcare repository, home of the Claude for Healthcare plugin, bundles its own copy of the document extractor at `servers/documents/src/extract.mjs`. The copy exists so that the server's bundle stays self-contained. As a result the extraction code lives in two places, and a fix has to be ported to both `servers/documents/src/extract.mjs` and the doc-extract skill's `scripts/extract.ts`.